**Enterprise Frontier Safeguards**, listed under **Programs** in Anthropic's Verification Portal (portal.anthropic.com), is where a company approved through a vendor begins turning on EFS, which is in beta. After reading what getting access changes, the company clicks the setup button shown there, such as **Finish setup**. It answers whether each organization is for internal use or customer use, confirms the program requirements and accepts the terms. The company can't undo some of these choices itself, including linking another of its organizations, selecting **Customer use** and accepting the terms.